A developer of a résumé-screening helper ran her test set once with the old prompt and once with a new one. The new prompt scored slightly higher with Claude, and she was ready to ship it. Out of curiosity she ran the old prompt again, and this time it came out on top.

One repetition, or rep, yields a point estimate with no error bar. Differences smaller than the run-to-run spread are not meaningful, and a single run per prompt cannot show how wide that spread is.

An eval for a Claude API application has two requirements here. The runner must support reps, so that each case can be tried multiple times. And the reported numbers must carry intervals. Once both prompts have several reps, she compares the gap between them with the spread, and she treats a smaller gap as no meaningful difference.